Gareth, a release engineer, knows that his company's LLM gateway (its proxy in front of the model provider) wants a bearer token. Tidying a GitHub workflow, he is tempted to keep only the token variable and delete the API key line as a duplicate.

In Claude Code GitHub Actions, a bearer-token gateway needs both variables set to the gateway key, alongside the base URL:

```yaml
steps:
  - uses: anthropics/claude-code-action@v1
    env:
      ANTHROPIC_BASE_URL: https://llm-gateway.example.com
      ANTHROPIC_API_KEY: ${{ secrets.GATEWAY_API_KEY }}
      ANTHROPIC_AUTH_TOKEN: ${{ secrets.GATEWAY_API_KEY }}
```

The two lines do different jobs. Claude Code sends the `ANTHROPIC_AUTH_TOKEN` value in the `Authorization` header, which is what the gateway reads. `ANTHROPIC_API_KEY` has to stay because the action runs a credential check before it starts Claude Code, and that variable passes it. The step should not have an `anthropic_api_key` input.